**Q: First time building a Zoom Meeting SDK project in Visual Studio, and it stops with "Cannot open include file 'json/json.h'". What am I missing?**

The include path for jsoncpp, one of the project's required libraries, isn't configured. The Meeting SDK Windows reference in the Zoom plugin (Anthropic's knowledge-work-plugins repository) says to first make sure vcpkg, the C++ package manager, has installed jsoncpp:

```powershell
.\vcpkg install jsoncpp:x64-windows
```

Then add its include folder to **Additional Include Directories** in the project properties:

```
C:\vcpkg\packages\jsoncpp_x64-windows\include
```

As an alternative, open Project Properties → vcpkg and set Use vcpkg manifest to Yes. The command and path shown here are the x64 versions.